The content rewrite guide in the seo-ai-visibility skill of Anthropic's small-business plugin recommends question pages, meaning pages organized around real customer questions. It reasons that customers now ask questions out loud, so this format performs for people and for machines. The questions should be ones the business owner actually gets, pulled from email, the inbox, quote requests and reviews. The guide warns: "Invented FAQs read like invented FAQs."